Early benchmarking cited by Anthropic found that "swarm architecture slightly outperforms supervisor architecture across the board." The explanation given in Anthropic's guide "Building Effective AI Agents" is that agents can work with one another directly instead of going through supervisory translation layers. Letting every agent talk to every other agent, a many-to-many form of communication, removes the bottlenecks of a hierarchy. The guide places this design among its emerging patterns and calls it the network, or peer-to-peer, architecture.